The Compliance API must be turned on before an organization can use the beta Safety Cases API, which lists, reads, and responds to the Safety Cases that Anthropic sends. That step comes first on Claude Platform, on Claude Platform on AWS, and on Claude Models on Google Cloud (Anthropic managed). The second step is specific to the platform. Claude Platform calls for a Console Admin API key. AWS calls for IAM actions, and the caller authenticates with AWS credentials. Google Cloud calls for IAM permissions, and the caller authenticates with Google Cloud credentials.